# How the Zoom Meeting SDK for Electron Is Structured

The Zoom plugin in Anthropic's `knowledge-work-plugins` GitHub repository is a partner-built Claude plugin for planning, building and debugging Zoom integrations. One of its skills, `zoom-meeting-sdk-electron`, lives at `partner-built/zoom-plugin/skills/meeting-sdk/electron/SKILL.md`. It serves developers who are building Electron desktop applications that embed Zoom meetings through the Electron wrapper of the Zoom Meeting SDK. Its scope takes in the Node addon wrapper, JWT auth, join/start flows, settings controllers and raw data integration.

## Layers

According to the skill, the Electron wrapper is built on top of the native Meeting SDK, with Node addon bridges. The architecture in Electron follows a service/controller/event model, which has its own document, `concepts/sdk-architecture-pattern.md`.

## Lifecycle

The skill describes the life of an app as five stages in a fixed order:

```
init -> auth -> join/start -> in-meeting -> cleanup
```

Initialization comes first and authentication second. Only then does the app join or start a meeting, run through the in-meeting stage and finish with cleanup. The document `concepts/lifecycle-workflow.md` covers this sequence, and it is the first item in the skill's "Start Here" list.

## Authentication

The second stage involves an SDK JWT (JSON Web Token). The skill's instruction on credentials is one line: "Keep SDK key/secret server-side; generate SDK JWT on backend." The key and secret therefore stay out of the desktop app, and the backend is where the token is produced. SDK JWT generation and auth callbacks are treated in `examples/authentication-pattern.md`.